**Q: I thought Zoom Component View gave you 1080p out of the box. Is that so, and what other media switches are there?**

It is 720p that is enabled by default. In Zoom Meeting SDK Web Component View, `client.init()` takes four boolean media options, according to the Component View skill in the partner-built Zoom plugin for Claude. `enableHD` enables 720p video and defaults to `true`. `enableFullHD` enables 1080p video and defaults to `false`. `patchJsMedia` auto-applies media fixes, and `leaveOnPageUnload` cleans up on page unload; both default to `false`. This call turns on the three that start off:

```javascript
await client.init({
  zoomAppRoot: meetingSDKElement,
  enableFullHD: true,
  patchJsMedia: true,
  leaveOnPageUnload: true,
});
```

`meetingSDKElement` is the container for the meeting UI.